**Keeping rounds of skill test results apart**

Evaluating an Agent Skill produces results per round, per test case and per condition, and the folder layout follows that order. A full pass of the eval loop goes in a numbered folder such as `iteration-1/`. Each test case goes in a folder beneath it, such as `eval-top-months-chart/` or `eval-clean-missing-emails/`. The two conditions go in `with_skill/` and `without_skill/`. All of this is placed in a workspace directory beside the skill directory rather than inside it: `csv-analyzer-workspace/` for the skill in `csv-analyzer/`.